**`invalid_request_error` with the browser use toolset**

`invalid_request_error` is what the Claude API returns when a browser use request is malformed. The API validates the `browser_toolset_20260801` entry in `tools`, along with every `tool_use` and `tool_result` block in the conversation that belongs to a member, one of the toolset's individual tools such as `navigate` or `screenshot`. The error comes back before Claude runs. Setting `model` to one that doesn't support `browser_toolset_20260801` produces the same error.